**Which models can swap tools and keep the cache?**

Picking a model for an agent whose tools come and go affects how often its Claude API prompt cache is rebuilt. Thirteen models can take the change inside the conversation: Claude Haiku 5.5, Sonnet 5.5, Sonnet 5.6, Opus 4.8, Opus 5, Opus 5.5, Opus 5.6, Fable 5, Fable 5.1, Fable 5.2, Mythos 5, Mythos 5.1 and Mythos 5.2. Claude Sonnet 5 is the explicit exception. The mechanism is the pair of `tool_addition` / `tool_removal` blocks, unlocked by sending `inline-tools-2026-09-15` or `mid-conversation-tool-changes-2026-07-01` as a beta header.